An answer from Claude that breaks off partway can be continued from the place where it was cut short. The Claude API feature that does this is called Resumable Messages, and its launch in beta was announced on December 22, 2026. A developer opts in by sending `resumption-2026-10-08` as the beta header, which the feature requires.